**Why isn't Claude using GitLab in the thread we already had open?**

*So our admin added the GitLab connector to Claude Tag this morning, and my colleague's fresh thread works fine, but our long-running one acts like nothing changed. Is it broken?*

What you describe matches how Claude Tag handles a newly added connector. New threads pick up the GitLab connector on their own, which is why your colleague's thread worked right away. An existing thread doesn't. There you have to ask Claude to use the service by name, for example by telling it to use GitLab to check a pipeline's status.

To confirm the connector is on in your channel, ask `@Claude what can you access from this channel?` in a new thread.